A mentor teacher and her trainee disagree about a handout. The trainee calls it helpful support, while the mentor suspects that students could finish it without thinking. The English language arts (ELA) reference of Anthropic's `k12-lesson-differentiation` skill offers one question to settle such cases: "does the scaffold leave the intellectual work to the student, or does it perform the work for the student?" If it performs the work, the reference says, it is not a scaffold. Its own examples show both outcomes. A pre-filled graphic organizer that leaves only a blank for the final answer is listed as a failure, while a sentence support like "My claim is ______. One reason is ______." is acceptable because it structures thinking without completing it.